**Q: This morning's Daily brief never showed up, and the run record says `status: held`. I'm guessing my bookmarks and ledger were left alone?**

Your guess is correct. In the Daily brief quickstart for Claude Managed Agents, a run record with `status: held` means the post could not reach its destination. Nothing else in the state store changed, and that is by design.

The state store is the read-write memory store mounted at `/mnt/memory/state/`, which holds the agent's bookmarks, ledger, notes and run records. The quickstart is built so that the post is confirmed before anything is recorded, which is why a held run leaves the bookmarks and ledger as they were.